**Q: If I don't give the Small Business plugin a salary, it'll just estimate a market range for the job ad, won't it?**

It is told not to. The Job Post Structure Guide in the job-post-builder skill of Anthropic's Small Business plugin instructs Claude to omit the Compensation + Benefits section entirely when the user hasn't provided compensation, and it says plainly, "don't invent a range." When you do supply the details, the section should list the salary range, equity if applicable, and 3–5 standout benefits. To have pay appear in the post, give Claude the range yourself.